A 400 response from a Claude Managed Agents memory store endpoint (under `/v1/memory_stores`) can come from sending two beta headers at once. Agents, environments, sessions and vaults use `managed-agents-2026-04-01`, but memory stores have their own value, and combining the two on one memory store request is rejected. Raw HTTP requests should send only `anthropic-beta: agent-memory-2026-07-22`. Code that calls `client.beta.memory_stores.*` in the Python or TypeScript SDK gets the correct header without setting it by hand.